**Command queuing in Claude Code**

Claude Code queues a command that you send while Claude is responding and runs it once the current turn finishes. Some commands are exceptions: `/status`, `/tasks` and `/usage`, among others, run immediately and do not interrupt the response. With fullscreen rendering, dialog commands such as `/theme` and `/help` also open right away. That dialog behavior depends on the version: before v2.1.234, Claude Code queued those dialogs until the turn finished.